**Q: Computer use in Claude Managed Agents: possible?**

Not currently. The computer use tool, which gives Claude screenshot, mouse and keyboard control of a desktop, isn't available in Claude Managed Agents at this time. It is a client toolset, meaning your own application executes every call Claude makes, in an environment you control. To use it, send a Messages API request with `{"type": "computer_toolset_20260801"}` in the `tools` array on a model that supports that version, such as `claude-opus-5-6`. Your code then runs the actions Claude requests and sends back the results.